**Since Fn+→ is End on my MacBook, Ctrl+Fn+→ should jump to the latest message in Claude Code, right? It does nothing.**

That chord doesn't get through to Claude Code on macOS. As a result, a MacBook keyboard has no working jump-to-bottom shortcut out of the box in fullscreen rendering, the research-preview renderer that scrolls the conversation inside the app.

You have three ways around it. Click the `Jump to bottom` button that floats over the bottom edge of the transcript while you're scrolled up. Or roll the mouse wheel down to the bottom, which resumes following new output. Or rebind the `scroll:bottom` action to a chord that your keyboard is able to send.